Trying out a parameter called `baz` that isn't public yet raises only a type-checking problem in the Anthropic TypeScript SDK, since requests aren't validated against their types when the code runs. Usually the value travels in a `POST` body or a `GET` query string. The exceptions are `DELETE` requests and calls lacking their own query or body parameters, where the SDK drops it silently.

```typescript
client.messages.create({
  // ...
  // @ts-expect-error baz is not yet public
  baz: "undocumented option"
});
```

The line that gets `baz` past the compiler is the `// @ts-expect-error` comment.